Permission rules in Claude Code cover the skills that an MCP (Model Context Protocol) server provides alongside its tools. A rule can block a server's skills, show a prompt each time Claude loads one, or skip the prompt. In the terminal, you add a rule by running this command:

```text
/permissions
```

A rule that targets all skills of one server has the form `Skill(mcp__<server>__*)`, such as `Skill(mcp__docs__*)` for a server named `docs`. Rules of that form require Claude Code v2.1.331 or later.